A test suite that marks each generated patch as passing or failing opens a saving on the Claude API, and so does any checker or validator. With such a signal, the expensive setting need only be spent on tasks the cheap setting got wrong. Anthropic's coding runs measured this at slightly more than half the cost of running all tasks at the higher setting, failed cheap attempts counted, with pass rate level or marginally better. The lever is called re-running failures at higher effort, where effort is `output_config.effort` on models that offer it.